**A default structure for legal launch reviews**

A product legal team that has never written down its own way of reviewing launches still needs a structure to work through. Anthropic's Product Counsel plugin supplies one, drawn from internal product-legal practice, in which each area of review is reduced to one key question plus a condition for skipping it automatically. The plugin's directory is product-legal in the anthropics/claude-for-legal repository on GitHub, and its launch-review skill keeps this fallback in the file `seven-category-framework.md`. Despite that filename, the document is titled the Eight-Category Launch Review Framework.